**What types go in and come out of `client.messages().create(...)` in Java? I'm writing a wrapper method and need its signature.**

A `MessageCreateParams` goes in and a `Message` comes out. This follows the Anthropic Java SDK's general rule: build an instance of a `Params` class, pass it to the corresponding client method, and receive the Claude API response deserialized into an instance of a Java class. With `client` as your `AnthropicClient`:

```java
import com.anthropic.models.messages.Message;
import com.anthropic.models.messages.MessageCreateParams;
import com.anthropic.models.messages.Model;

MessageCreateParams params = MessageCreateParams.builder()
    .maxTokens(1024L)
    .addUserMessage("Hello, Claude")
    .model(Model.CLAUDE_OPUS_5_6)
    .build();

Message message = client.messages().create(params);
```

Your wrapper can therefore accept `MessageCreateParams` and return `Message`, with no JSON parsing of its own.